`top_p` received a new default of 0.99 in Claude's Messages API on May 22, 2025, down from 0.999. The parameter governs nucleus sampling, and the change covered all models. Anthropic's aims were to increase answer quality and to decrease tool errors. Setting `top_p` to 0.999 in a request reverted the change.